**Four verb families in the Ravio MCP, compared**

The Ravio MCP connects Claude to Ravio's compensation data through tools, which are named operations that Claude can call. Each tool name opens with a verb, and grouping the names by verb makes the set easier to learn. Four of the families are compared here.

| Verb | Count | Tools |
|---|---|---|
| `find_` | 2 | `find_benchmarking_locations`, `find_job_positions` |
| `calculate_` | 3 | `calculate_equity_upside`, `calculate_hourly_pay`, `calculate_vesting_schedule` |
| `explain_` | 4 | `explain_band_market_target`, `explain_benchmark_differential`, `explain_category_gender_pay_gap`, `explain_employee_target` |
| `delete_` | 4 | `delete_band_group`, `delete_band_location`, `delete_bands`, `delete_scenario` |

The lookup family is the smallest of the four. Its two tools name benchmarking locations and job positions.

Calculation tools name quantities to be worked out: equity upside, hourly pay and a vesting schedule. None of the three mentions bands, unlike most of the deletion family.

Explanation tools name four subjects, which are a band's market target, a benchmark differential, a category's gender pay gap and an employee's target.

Deletion differs from the other three families because its verb names a removal. Three of its tools apply to salary band structures, namely band groups, band locations and bands. The fourth, `delete_scenario`, has a direct counterpart in `create_scenario`, so the Ravio MCP has tools for both making and removing a scenario.